**Q: I'm new to the Zoom Video SDK on Windows. What's the overall order of steps for getting a C++ app into a session?**

The Session Join Pattern example in the partner-built Zoom plugin, part of its Windows Video SDK skill in the anthropics/knowledge-work-plugins repository, reduces the process to five steps. First, initialize the SDK. Second, add your delegate, the object that receives the SDK's event callbacks. Third, join the session with `audioOption.connect = false`, so that audio is not connected at join time. Fourth, run the Windows message loop, without which the callbacks never fire. Fifth, connect audio inside the `onSessionJoin` callback, which reports that the join succeeded. In the example's `main()`, the calls `InitializeSDK()` and `JoinSession()` come before the message loop, and `JoinSession()` adds the listener before it joins.